A teaching assistant preparing a workshop on AI-generated documents has cloned a repository and needs to know which files to point students toward first. In the Skills cookbook of anthropics/claude-cookbooks (the `skills/` directory), the lessons are three progressive Jupyter notebooks, and the cookbook's CLAUDE.md marks the second and third as work in progress (WIP). The first notebook carries no such mark. The layout is:

```
skills/
├── notebooks/
│   ├── 01_skills_introduction.ipynb
│   ├── 02_skills_financial_applications.ipynb  # WIP
│   └── 03_skills_custom_development.ipynb      # WIP
├── sample_data/
├── custom_skills/
├── outputs/
├── file_utils.py
└── docs/
```

`sample_data/` holds financial datasets for the examples, and `custom_skills/` is the area for developing custom skills. Generated xlsx, pptx and pdf files land in `outputs/`. The module `file_utils.py` contains Files API helper functions, and `docs/` is used for implementation tracking.